**A change that touches two repositories (Managed Agents, Ruby)**

Say a feature needs edits in `org/backend` and matching edits in `org/frontend`. A single session of Claude Managed Agents (beta) can have both mounted. Describe every repository in a hash of its own, with its URL, a distinct mount path and a token, even when the token value is the same in both, as it is here. These `github_repository` hashes together form the session's `resources` array in the Ruby SDK.

```ruby
session = client.beta.sessions.create(
  agent: agent.id,
  environment_id: environment.id,
  async_tools: {type: "enabled"},
  resources: [
    {type: "github_repository", url: "https://github.com/org/frontend",
     mount_path: "/workspace/frontend", authorization_token: "ghp_your_github_token"},
    {type: "github_repository", url: "https://github.com/org/backend",
     mount_path: "/workspace/backend", authorization_token: "ghp_your_github_token"}
  ]
)
```